`/plugin-dev:create-plugin`, the plugin-dev toolkit's guided command for building Claude Code plugins, lists "Ask clarifying questions" first among its core principles. Under this principle Claude is told to identify all ambiguities in four areas: the plugin's purpose, its triggering, its scope and its components. The questions should be specific and concrete, asked in place of making assumptions. Claude is also instructed to wait for the user's answers before it proceeds with implementation.